One system lists a client's account as jointly owned, while another lists the same account as held in a trust. The lead advisor, an hour from her meeting, would rather not learn later that one version was quietly chosen. The estate-and-tax-brief skill in Anthropic's Claude for Financial Advisors plugin treats this as a material conflict. The custodian, the portfolio platform and the alts platform can each report titling or a beneficiary for the same account. When two of them disagree about what is on file, the skill tells Claude to stop and raise it with the advisor as a blocking question. Picking one value silently is ruled out, and so is footnoting the discrepancy. This is systems contradicting each other about present-day fact, which differs from the Step 5 comparison against what the estate plan intends.